**How to set up a team process in Fibery with Claude**

These steps follow the description in the Claude marketplace listing for the Fibery plugin. Fibery is a modular work platform, and the plugin links Claude to a Fibery workspace and teaches it how to build there.

1. **Add the plugin.** Its listing is at claude.com/marketplace/plugins/fibery-connector and offers an "Add to Claude" button.

2. **Give Claude the process.** You can write it out in your own words, whether it is a content calendar, a company wiki, sprints with bug tracking, or something no template covers. You can also begin from a process doc you already have or from a ready-made recipe like Shape Up.

3. **Answer Claude's questions.** The listing says Claude asks what it needs to know before building.

4. **Try the result.** According to the listing, Claude then sets up the databases, workflows, views and automations, and adds sample data to try them on.

5. **Ask for adjustments.** A priority field or a board grouped by stage are the listing's examples of changes you can simply request.

6. **Automate routine steps.** Fibery rules and buttons can be set up in plain words. Two instructions from the listing show the style: when a deal is won, create the onboarding project; when a bug turns critical, assign it and set a due date.

7. **Keep the setup.** Once you are happy with it, save it as a recipe so the next team can start from it.